**The GitLab role on Claude Tag's account**

The role that Claude's account holds in a GitLab group or project determines which of Claude Tag's API calls succeed. Admins should grant the lowest role that covers the intended work. Reading code and browsing issues and merge requests needs less than creating issues, posting review comments or acting on pipelines. GitLab's permissions reference at https://docs.gitlab.com/user/permissions/ lists what each role allows.